**Q: With the TestDino plugin, if I ask about flaky tests without naming a project, Claude goes straight to the test data, right?**

No. The testdino-health skill, part of the TestDino plugin in the anthropics/claude-plugins-community repository, sets a different order. When the project context is ambiguous, it tells Claude to always call TestDino's `health` tool first, before any other TestDino tool. Its guidance also says to start with `health` before project-specific TestDino actions if the `projectId`, the identifier of a TestDino project, is unknown. The `health` tool reports organization and project access, which lets Claude identify the target before running anything project-specific. Both rules are conditional: they apply when the project is unclear or the `projectId` is unknown.